**Q: Our cost model assumes each new Fable release costs the same or more. What should I enter for Claude Fable 5.2?**

That assumption is wrong this time: Claude Fable 5.2 (`claude-fable-5-2`) succeeds Claude Fable 5.1 at a lower price. These are the Claude API rates per million tokens (MTok):

| Item | Claude Fable 5.2 price per MTok |
|---|---|
| Input | $8 |
| Output | $40 |
| Cache reads | $0.20 (0.025x the input price) |
| 5-minute cache writes | $10 |
| 1-hour cache writes | $16 |
| Batch input | $4 |
| Batch output | $20 |

Claude Fable 5.1 charges $10 for input and $50 for output. Keep the cache-read figure in a per-model column of your spreadsheet, because cache-read prices differ by model and $0.20 won't hold for all of them.